**What files do "user", "project" and "local" point to?**

Q: I'm new to the Python Agent SDK, and `setting_sources` accepts three strings. I can't tell which file each one means, or which file ends up in git.

A: In the Python Agent SDK (`claude-agent-sdk`), each `SettingSource` value that you list in the `setting_sources` option of `ClaudeAgentOptions` corresponds to one settings file:

- `"user"` means your global user settings, stored in `~/.claude/settings.json`.
- `"project"` means the shared project settings in `.claude/settings.json`. This is the version-controlled file.
- `"local"` means local project settings, kept in `.claude/settings.local.json`. That file is gitignored when Claude Code saves a setting to it.

So the project file is the one your team shares through version control, and the user file lives under your home directory.